**Questions and answers: who uses Claude at Jane Street, and for what**

*How widely is Claude deployed at the trading firm Jane Street?*
Anthropic's case study of the firm says that Claude is deployed nearly wall-to-wall across the organization. Adoption sped up with each new model generation as research, engineering and design teams made AI part of their daily work.

*What do researchers do with agents?*
They supervise teams of them. According to the case study, those agents analyze code, monitor training runs and process results. Experiments that used to require constant supervision now run by themselves over a weekend.

*Is there a figure for the gain in throughput?*
One researcher estimated getting through about 50% more analysis than a year before. The number is that individual's own estimate. The case study characterizes the effect as more studies, tested faster.

*Is use limited to the research teams?*
No. Jane Street is bringing agents deeper into its research as their results grow more reliable, and use has also spread well beyond research. Designers now often write production-ready code for features and pass it straight to developers to merge.

*How is the overall benefit summarized?*
The case study ends on this quotation: "We've always had more ideas than we've had the bandwidth to execute on. Agents like Claude have dramatically improved our velocity, multiplying the impact each person can have."